**Four assumptions to drop when reading Anthropic Python SDK code**

Developers who arrive from other HTTP-based libraries often bring habits that do not fit the `anthropic` package for the Claude API.

*"Any HTTP client object will do."* The SDK ships two classes for customizing its HTTP layer, `DefaultHttpxClient` and the async `DefaultAsyncHttpxClient`. They are the recommended choice because the SDK's default timeouts and connection limits are preserved, which is why they take the place of a raw `httpx2.Client`.

*"`httpx` and `httpx2` are interchangeable."* They are separate packages. From version 1.0 on, `anthropic` is built on `httpx2`, and a client taken from `httpx` must never be passed in.

*"Changing servers means editing code."* A constructor argument is one route, and the environment is another. Setting `ANTHROPIC_BASE_URL` redirects the SDK to a different server, as does `base_url`. A custom server address does not rule out a custom HTTP client either, because both fit in one call:

```python
from anthropic import Anthropic, DefaultHttpxClient

client = Anthropic(
    base_url="http://my.test.server.example.com:8083",
    http_client=DefaultHttpxClient(proxy="http://my.test.proxy.example.com"),
)
```

*"The reply is a string."* What `client.messages.create` returns has a `content` attribute holding a list of block objects. A `TextBlock` may share that list with a `ThinkingBlock`, a `ToolUseBlock` or other kinds, so code inspects `.type` first and reads `.text` second:

```python
response = client.messages.create(
    model="claude-opus-5-6",
    max_tokens=16000,
    messages=[{"role": "user", "content": "Hello"}],
)
texts = [block.text for block in response.content if block.type == "text"]
```